For agentic work, `max_tokens` on the Claude API (the ceiling on one response's length) has two recommended values:

- 64,000 as the normal setting.
- 128,000, which is the maximum, when losing even one attempt to a cut-off is costly.

Responses of this size should be streamed. Any response that comes back with `stop_reason: max_tokens` should be handled as a failure, and cost savings should be sought through the effort parameter, which the model can see.